**We built a custom sandbox image for self-hosted Claude Managed Agents. Anything to change in it before enabling the egress gateway?**

Yes: start the worker through `cma-with-egress`. That requirement applies when you built your own sandbox image and you run the egress gateway, `cma-egress`, the proxy from the release archive that carries all internet traffic from sandboxes once it is on.

The gateway is off by default, and you turn it on to use environment variable credentials, where the sandbox holds only a placeholder and the gateway supplies the real secret. So check how your image launches the worker as part of that change, and route the launch through `cma-with-egress`.